# A minimal gateway configuration for self-hosted Claude Managed Agents, read line by line

The settings file below sends the model calls of a self-hosted Claude Managed Agents server to a model gateway that accepts one long-lived key. On Docker Compose, this file is `compose.config.yaml`.

```yaml
inference:
  provider: gateway
  gateway:
    url: https://gateway.example.com/messages
    format: anthropic-messages
    model_map:
      <model-id>: "<gateway-model-id>"
  credentials:
    supplier: env
    env:
      var: GATEWAY_KEY
    send_as:
      header: X-Gateway-Key
```

**`provider: gateway`.** Every other line here takes effect only with this provider.

**`url`, `format`, `model_map`.** All three are required, and none has a default. They give the address that receives model calls, the request format that the gateway accepts, and the gateway's ID for each model ID that agents can name.

**No `streaming` line.** `anthropic-messages` is the only format for which `inference.gateway.streaming` defaults to `true`, so replies arrive as the model produces them. With `bedrock-invoke` or `vertex-raw-predict`, the default is `false`, and streaming needs an explicit `true`.

**`supplier: env`.** The supplier says where the gateway's credential comes from. It is required and has no default. `env` means one long-lived key. The alternatives are `oauth_exchange`, for short-lived tokens, and `azure`, for Microsoft Entra ID tokens issued to the server's own Azure identity.

**`var: GATEWAY_KEY`.** With `env`, this setting is required. It names the environment variable that holds the key. The key itself stays in the server's environment, because credentials never go in the settings file.

**`header: X-Gateway-Key`.** Without a `send_as` block, the credential would travel in `Authorization` after the word `Bearer`. Under any other header the default is no scheme, so this gateway receives the bare key. To put a word in front of it, set `inference.credentials.send_as.scheme`.